A developer writing error handling for a logout feature asks where in a refusal she can find a stable value to branch on. In the Claude platform's beta organization Users API, every error from Sign Out User (`POST /v1/organizations/users/{user_id}/sign_out`) has a `details` object that contains the `error_code` string. For an owner refusal, `details` holds:

```
error_code: "cannot_sign_out_owner"
```

Each of the six errors has its own details type:

- `BetaCannotSignOutOwnerErrorDetails`: `cannot_sign_out_owner`
- `BetaCannotSignOutSelfErrorDetails`: `cannot_sign_out_self`
- `BetaCannotSignOutPrimaryOwnerErrorDetails`: `cannot_sign_out_primary_owner`
- `BetaCannotSignOutManagedMemberErrorDetails`: `cannot_sign_out_managed_member`
- `BetaCannotSignOutMembershipAdminErrorDetails`: `cannot_sign_out_membership_admin`
- `BetaCannotSignOutPrivilegedMemberErrorDetails`: `cannot_sign_out_privileged_member`

She can read `error_code` from `details` and handle each of the six values separately.